When one AI agent reports a number about a place, a second agent may want to verify it. The Claude marketplace listing for Emem describes a way to do this: each number is cited by a token, and another agent checks that token offline. Questions about any place go to what the listing calls the world fact agent, which is included in the Emem plugin.